A small agency's tech lead wants to experiment with a scheduled Slack digest for a few days, then either start clean or remove it altogether. The Daily brief quickstart (anthropics/claude-quickstarts, on Claude Managed Agents) says to keep the deployment paused while testing. He does not have to pause it himself at first, since `agents/setup.sh` pauses it on creation. Manual runs still work in the paused state, so `scripts/run.sh` remains available for trials.

Two scripts handle cleanup. `scripts/reset-state.sh` empties the state store afterwards; that store is where bookmarks, the ledger, notes and run records are kept. `scripts/teardown.sh` goes further and removes all six resources: the agent, the environment, both memory stores, the vault and the deployment. If he keeps the project, unpausing is the last setup step.